**Q: Say an operator runs `openshell policy update` by hand on a sandbox managed by claude-quickstarts' openshell-policy. Surely the prover blocks it first if it exceeds the ceiling?**

It doesn't. `openshell rule approve` and `openshell policy update`, run at the OpenShell gateway, take effect at once with no proof against the ceiling, the signed limit on that kind of agent's network access.

They differ in what gets recorded. `grow`, the step that decides proposals, records an approved proposal as a grant with `approved_by: gateway`. A `policy update` has no proposal behind it, so nothing records it. The check comes later: `verify-sandbox` examines the sandbox's whole policy, however it got there, at the Claude Managed Agents session's next work item.